**`run_test_case(test_case)` with a model grader**

`run_test_case` is the Python function in Claude Academy's Claude with Amazon Bedrock course that evaluates one test case. It gets an output from `run_prompt`, passes the test case and output to `grade_by_model` (the model grader, which returns a parsed evaluation), and returns a dict with the keys "output", "test_case", "score" and "reasoning".

```python
def run_test_case(test_case):
    output = run_prompt(test_case)

    # Get model evaluation
    model_grade = grade_by_model(test_case, output)
    score = model_grade["score"]
    reasoning = model_grade["reasoning"]

    return {
        "output": output,
        "test_case": test_case,
        "score": score,
        "reasoning": reasoning
    }
```